# Moving Claude Desktop to the Enterprise Admin Console: an overview

An organization can configure Claude Desktop on its devices through MDM (mobile device management), a bootstrap server, or the configuration window inside the app. A fleet managed in any of these three ways can move to the Enterprise Admin Console. The organization keeps its inference provider through the move, with one exception: a fleet whose provider is the Claude API can't keep it.

Two things come before the migration itself. The administrator requests an organization and connects an identity provider. After that, the steps should be tried on a test device before they reach the whole fleet.

Users' earlier work doesn't leave their machines during the move. It remains on each device, and when automatic import is on, Claude Desktop makes a copy on that same device so that the work shows up under the organization. The copy happens a single time per device, at the first app start after the user has signed in to the organization. Because there is only one pass, the console configuration needs to be finished before anyone signs in.

The single pass also matters when choosing test hardware. A device that has already migrated into a different admin console organization, a test organization for example, doesn't migrate again. For such a device, the administrator can let the user import earlier sessions instead.

Sign-in closes the process. Users sign in to Claude with their work email address and then restart the app. On a device that was configured inside the app, the user signs out and picks the Anthropic sign-in option.